If you want an AWS organization policy exception narrower than an account-wide one for your Enterprise Frontier Safeguards (EFS, in beta) bucket on Amazon S3, you need to know who calls and what they call. The callers are IAM roles in Anthropic's AWS account, with the name prefix `anthropic-storage-broker-` or `anthropic-review-broker-`. The exception must let them make two calls: `sts:AssumeRole` and `sts:SetSourceIdentity`.